**Reading the advisor's guidance as text**

A developer who wants to see what an advisor model said through the Claude API advisor tool (beta) needs an advisor that answers in plaintext. Claude Opus 4.8 does, provided the executor (the request's top-level `model`) accepts it, as `claude-sonnet-4-6` does:

```json
{
  "type": "advisor_20260301",
  "name": "advisor",
  "model": "claude-opus-4-8"
}
```

The advice is then found in a `text` field, accompanied by `stop_reason`, inside the `content` of the `advisor_tool_result` block. Content of this readable form carries the type `advisor_result`.